**Which ID goes where? A reference card for Claude Managed Agents in Go**

Code written against the beta Managed Agents API in the Anthropic Go SDK passes many identifiers around. This card lists where each one comes from and which field expects it.

| Identifier | Origin | Destination |
|---|---|---|
| `agent.ID` | an agent created beforehand | `Agent: anthropic.BetaSessionNewParamsAgentUnion{OfString: anthropic.String(agent.ID)}` in `client.Beta.Sessions.New` |
| `environment.ID` | an existing environment | `EnvironmentID` in the same `anthropic.BetaSessionNewParams` |
| `file.ID` | `client.Beta.Files.Upload(ctx, anthropic.BetaFileUploadParams{File: csvFile})`, where `csvFile` is an opened file such as the result of `os.Open("data.csv")` | wherever the upload has to be identified, such as a session's file resource |
| an event ID like `sevt_abc123` | an `agent.custom_tool_use` event | `CustomToolUseID` in `BetaManagedAgentsUserCustomToolResultEventParams` |
| `event.EventID` | an `event_delta` in the live stream | `acc.AgentMessageText(event.EventID)` |

The fourth row ties a custom tool result to its request: the value is the ID of the very event in which the agent asked for the tool. Check that event's `evaluated_permission` first, confirming an `ask` before running anything and leaving a `deny` unrun and unanswered.

The last row concerns live previews. With `var acc anthropic.BetaManagedAgentsEventAccumulator` declared and `acc.Accumulate(event)` called for every event, the lookup yields the message text received up to that point.

To see the event IDs of a session, walk its events with the auto-paginating iterator and inspect the error once the loop ends:

```go
iter := client.Beta.Sessions.Events.ListAutoPaging(ctx, session.ID, anthropic.BetaSessionEventListParams{})
for iter.Next() {
    event := iter.Current()
    fmt.Printf("%s: %s\n", event.Type, event.ID)
}
if err := iter.Err(); err != nil {
    panic(err)
}
```

Agents are persistent, so `agent.ID` is stored once and reused for each new session.